**Content is enabled for our org, yet some Inference hooks file frames still say `not_sent`. Did the setting not stick?**

Read `content.reason` to find out. `not_enabled` means your organization hasn't turned content on. `not_supported` means the upload route doesn't send content. A `null` reason means neither explanation fits. A frame from such a route contains:

```json
"content": {
  "type": "not_sent",
  "reason": "not_supported"
}
```

Your AI security server still owes a verdict, which it decides from the rest of the frame by your own policy. `sensitivity_labels` doesn't depend on whether `content` holds the file, so label information isn't affected by the missing bytes. File checks are in beta, and Inference hooks are available only to Claude Enterprise organizations.